A student called Amara has defined two Python tools for an AI app to call. When she executes her file, it finishes at once and nothing is left waiting for requests.

Her Model Context Protocol (MCP) server still needs its startup code. With the Python MCP SDK (2.4.0 or higher, on Python 3.11 or higher), a server that talks over STDIO, the standard input and output streams, is started by calling `mcp.run(transport="stdio")` inside a `main()` function:

```python
def main():
    mcp.run(transport="stdio")


if __name__ == "__main__":
    main()
```

`mcp` is the same server object her tools were registered on with `@mcp.tool`. The `if __name__ == "__main__":` block calls `main()`. One caution applies to STDIO servers: writing to stdout corrupts the JSON-RPC messages and breaks the server. Amara should leave `print()` out entirely and use the `logging` module, which writes to stderr.